**Vapi plugin for Claude**

Vapi is a plugin listed in the Claude marketplace at claude.com/marketplace/plugins/vapi. Its listing describes three activities that it supports from within Claude: building Vapi voice AI agents, testing them, and managing them. The plugin comes in two parts, the Vapi connector and a set of skills, and the skills cover areas of voice agent work such as assistants, calls, phone numbers and simulations.